Monday morning, four analysts at an insurance firm report that their coding sessions have been waiting for half an hour. Leila, the on-call platform administrator, wants to know how big the backlog is and why nothing starts.

The firm uses Claude Code self-hosted environments (public beta for Team and Enterprise plans) with on-demand runners, where an orchestrator runs a `spawn-runner` hook to boot one runner per session. When sessions stay queued, she can work in this order:

1. Check the body of the orchestrator's `/healthz` response for queue counts.
2. Open the environment's **Activity** tab on the **Cloud environments** admin page at https://claude.ai/admin-settings/cloud-environments.
3. Expand a failed session to read its spawn error.
4. Select **Retry** to re-request the session. Retrying a blocked session takes the Owner role.